While testing, a developer of a code-review bot gave its toolset a different permission policy. To go back, she deletes the `default_config` line from the agent file and syncs. The plan reports no change, and the old policy remains.

With `ant apply` (Anthropic CLI, `ant` 2.18.0 or later), a key inside a field is changed or reset by writing out the full value, even when it is the default. Deleting the key or writing `{}` is not the way:

```yaml
tools:
  - type: agent_toolset_20260401
    default_config: {permission_policy: {type: auto}}
```

Here `auto` is the policy she wants. If a key such as `default_config` or its `permission_policy` is deleted, `ant apply` can keep the old value, and any other update to that Claude Managed Agents resource can reset the key to its default without showing it in the plan. Deleting a `metadata` key does remove it.